**Can we run our own policy check on Claude conversations before they go through? We're on a Team-sized setup and I heard about "hooks."**

The feature you mean is Inference hooks, and it is available only to Claude Enterprise organizations, so confirm that first. The integration you build is called an AI security server. It is an HTTPS service that you run and Anthropic calls. For each governed request, Anthropic sends your server a signed `POST` that carries the conversation transcript, and your server answers with a verdict: allow or deny. Note the direction of traffic. Your code receives the call from Anthropic and returns the decision in its response.